Research and the Google Workspace integration, the two Claude app features launched on April 15, 2025, were presented by Anthropic as steps toward a vision that it had introduced earlier that year. In that vision, Claude is a collaborative partner that "delivers hours of work in minutes." Anthropic said that, in line with it, the company was continuing to expand the context Claude has access to and the kinds of outputs that users can generate with Claude for personal and professional work.